**vidiq-new-upload-review**

`vidiq-new-upload-review`, included in the vidIQ plugin for Claude, assesses a new YouTube upload. Its benchmark is the channel's own performance at the same publication age, meaning the same amount of time after publishing. During the upload's first hours or days, the component recommends one of three courses: wait, inspect packaging, or reassess.